Tomás reviews pull requests for a data platform group. Engineers keep renaming columns and forgetting to update the notes that their AI agent reads, and he is tired of chasing them.

Anthropic's data team handled this with repo layout and automation, as it described in its June 3, 2026 article on self-service analytics with Claude. It colocated its skill markdown files, the docs the agent reads on demand, in the same repo as its transformation models, so the PR that changes a model also updates the doc describing it. A code-review hook flags any reporting-model change that doesn't touch a skill file. At the time of that article, roughly 90% of the team's data-model PRs included a skill change in the same diff. The team also regularly pruned skill scaffolding as models improved and earlier failure modes no longer applied.